Forward-looking planning, such as asking "if we were structuring this fresh today, how should we think about it?", is the only intended reason to run a prospective-style analysis on a worker who has already started, and the user should have a separate plan for remediation. Getting there takes a clear "proceed anyway" or equivalent wording; a tentative "I guess" leads to another prompt. These conditions govern the override of the hard gate in worker-classification, a skill of the employment-legal plugin in Anthropic's claude-for-legal repository.